**Getting a Pass@5, Pass@10 and Pass@20 table in one call**

Comparing retrieval setups is easier when each one is scored at several cutoffs and shown in the same format. A single Python call can load queries from a JSONL file, test a `VectorDB` or `ContextualVectorDB` at each value of k, and print a summary with Metric, Pass Rate and Score columns. Pass@k measures whether the right chunk lands in the first k results, and the cutoffs default to 5, 10 and 20. The Claude Cookbook guide on contextual retrieval (September 13, 2024) names this helper `evaluate_and_display`:

```python
def evaluate_and_display(db, jsonl_path: str, k_values: list[int] = None, db_name: str = ""):
```